On Monday morning, a risk analyst at a chemicals distributor faces a long list of business customers and time to examine only some of them. He wants to know who is slipping and where to begin.

D&B Finance Analytics, available through the Claude marketplace, covers both needs with example prompts from its listing. To monitor portfolio health, he can ask, "Which customers in my portfolio show elevated risk or signs of deterioration?" To prioritize risk management activities, he can ask, "Which customers should I review first based on recent alerts, exposure, and risk changes?" The first question finds the customers showing trouble. The second asks for an order of review using three named inputs: recent alerts, exposure and risk changes. His company needs a D&B Finance Analytics license for either, since the product requires one.